`offline_access` is the scope that determines whether a sign-in creates a lasting link, called a sign-in connection, between a person and an app in signing in with Claude (Beta Service). A sign-in that includes the scope makes a connection, and one that lacks it makes none. In the second case, a revocation request with the access token ends that token alone, and `revoked_connection_ids` in the response is empty.